**Our sign-off form for Agent Skills has a single box: "output looks good." What's missing?**

Four of the five dimensions that an enterprise approval gate should cover before deployment. Your box corresponds to output quality, meaning whether the Skill produces correct, useful results. Add these:

- **Triggering accuracy:** the Skill activates for the right queries and stays inactive for unrelated ones.
- **Isolation behavior:** the Skill works correctly on its own.
- **Coexistence:** adding the Skill doesn't degrade other Skills.
- **Instruction following:** Claude follows the Skill's instructions accurately.

Give each of the five its own line on the form, and have every Agent Skill clear all of them before it is deployed.